**I get that deleting the advisor mid-chat is risky. But tweaking its `caching` is just a performance knob, so that's harmless, right?**

It isn't harmless. For the Claude API advisor tool (beta `advisor-tool-2026-03-01`), a change to `caching` is in the same class as removing the tool or changing its `model`. All three are edits to `tools`, and each invalidates the thinking blocks already in the conversation history.

Where the history-editing check is enforced, as it is for every account on Claude Opus 5.6, Claude Sonnet 5.6, Claude Fable 5.2 and Claude Mythos 5.2, the edited request returns a 400 unless `thinking.block_binding.prefix_mismatch_behavior` is `"drop_block"` on it and on every later request. Set `caching` once, and save any change or removal of the advisor for new conversations.